**Checking that your database holds the right link**

To verify that the customer record in your back end points at a real connection, compare the `connection_id` you saved from the code exchange with what the Claude Console displays. Open your OAuth app, go to its **Overview** tab and find the customer. For apps that use the Linked billing beta, the list showing each customer and connection ID is called **Linked customers**.